**How many tokens came from the cache? (Claude Agent SDK for Python)**

To check whether an agent run wrote to or read from the prompt cache, gather every event from the `ClaudeSDKClient` response stream into a list and take its final element. That element is always the `ResultMessage`, since `receive_response()` yields it last. Fall back to an empty dictionary with `or {}`, then look up each count with a default of 0. The three numbers live in the `usage` field.

```python
messages = [m async for m in client.receive_response()]
usage = messages[-1].usage or {}
written = usage.get('cache_creation_input_tokens', 0)
read = usage.get('cache_read_input_tokens', 0)
plain = usage.get('input_tokens', 0)
```